Being a Claude Enterprise organization is the condition to check before writing code that works with RBAC Groups through the Claude API. A script that lists a group's members through `GET /v1/organizations/rbac_groups/{rbac_group_id}/members`, for example, depends on it. That endpoint sits inside the RBAC Groups API, and the RBAC Groups API is not available to organizations other than Claude Enterprise ones.